The market data manager at a hedge fund holds a list of vendor subscriptions. Portfolio managers keep asking her which providers of ratings, risk and company figures Claude can query.

Anthropic's guide "Claude for the financial industry" lists MCP connectors relevant to financial services firms. An MCP connector gives Claude access to a specific data source over the Model Context Protocol, an open standard through which Claude queries the provider's system directly instead of an uploaded copy.

Two categories cover her question. For credit and risk data, the guide names Dun & Bradstreet, Moody's and Verisk. For market and company data, it names Daloopa, FactSet, Fiscal.ai, LSEG, MSCI, Morningstar, PitchBook, S&P Capital IQ and FMP. She can check her subscription list against these twelve names.